**We got `org_member_limit_exceeded` back from the Claude API, and we've sent a bunch of invites nobody has accepted yet. Am I right that those unaccepted invites are using up our allowance?**

Yes. Pending invites count toward the member limit, so invitations that are still waiting take up room just as members do. In the Claude API's Organization endpoints, `org_member_limit_exceeded` is returned with HTTP status 400 and means that your organization has reached the member limit that Anthropic set for it. When you compare your headcount against that limit, add the outstanding invites to the people who have already joined.